A request to the Claude API's Create a Message endpoint that gives an image or document by URL, includes the `web_fetch` tool, or uses `mcp_servers` depends on those capabilities being on for the organization. Where Anthropic has switched them off, they are unavailable to the request, and the API responds with a 400. That response is identified by the code `organization_url_fetch_disabled`.